A review of LinkedIn Ads spending that leaves spend unchanged and avoids forecasting unsupported outcomes is what one skill from Automations.app is built to give. It looks at budgets, pacing, bid strategy, frequency and cost tradeoffs. That skill is `linkedin-ads-budget-bidding`, included in the Claude marketplace plugin LinkedIn Ads Optimizer – Automations.app.